A leaked Claude API key can lead to exposed data and to charges for someone else's abusive traffic. One way to lower both risks is to limit which network addresses the key works from, so that a thief outside those networks finds it much harder to use. Anthropic offers this control as IP allowlisting, currently in beta: the organization names its trusted IP ranges, and covered requests are allowed only from them.